**Q: If I let Claude Code set up tau2-bench for me, how is it told to handle my API key?**

`TAU_BENCH_SETUP.md`, the τ-bench setup guide in Anthropic's "Picking the Right Model" workshop, tells Claude to check first whether the key is reachable, with a one-liner that prints only a status word:

```bash
python3 -c "import os; print('set' if os.environ.get('ANTHROPIC_API_KEY') else 'missing')"
```

If it prints `set`, Claude is to write the key into `.env` by string-replacing the placeholder, so the key never reaches the transcript:

```bash
python3 -c "
import os
key = os.environ['ANTHROPIC_API_KEY']
with open('.env') as f: s = f.read()
s = s.replace('ANTHROPIC_API_KEY=<your_key_here>', f'ANTHROPIC_API_KEY={key}')
with open('.env','w') as f: f.write(s)
"
```

If it prints `missing`, the guide tells Claude to have you edit `.env` yourself, and not to hunt for the key in shell profiles or credential stores.